Cloning an agent should have been routine for the developer of a pharmacy-aisle product finder, built on self-hosted Claude Managed Agents. The original agent, configured for quick replies, still runs after last month's provider change. Saving a copy with the same settings fails:

```
fast speed not supported for model
```

The message appears at save time, when an agent sets `speed` to `"fast"` for a model that the server doesn't accept in fast mode. The original escapes it because it was saved earlier. When a server stops accepting fast mode, such as after a provider switch, existing agents run at standard speed with no error, so the original is no longer fast either.

The copy saves past this error once `speed` is left out. Keep the field only when the server accepts fast mode for the model and the inference provider also serves that model in fast mode.